For JSON answers that conform to a developer-supplied schema, Claude Platform offers choices in both the Haiku and Sonnet families. On the Haiku side, `claude-haiku-4-5-20251001` and `claude-haiku-5-5` qualify. On the Sonnet side, `claude-sonnet-4-6`, `claude-sonnet-5`, `claude-sonnet-5-5` and `claude-sonnet-5-6` do. These six models all support the feature named structured outputs.